**`plugin-dev` and `mcp-server-dev`**

`plugin-dev` and `mcp-server-dev` are two plugins that Anthropic publishes for Claude Code, its command-line coding tool. Their skills walk Claude through building a plugin or an MCP server with you. Both are in the `anthropics/claude-plugins-official` repository on GitHub, at `plugins/plugin-dev` and `plugins/mcp-server-dev`.